A brief label such as "In a call" can appear in a Mac user's menu bar, and nowhere else, through Claude Duet for Mac. Working it out means the app looks at connected displays, power, and time zone; the frontmost app; calls and microphone use in other apps; the most recent typing, clicking, or scrolling; and screen lock, sleep, the screen saver, screen mirroring, and user switching. The feature starts switched off. Enable "Show Claude Duet in the menu bar," then turn on "Show your status in the menu bar" in Settings > General.